**What a multi-model harness runs into on the Claude API**

Suppose an application saves money by giving simple turns to a less expensive Claude model, falls back to another model during an outage, or moves an ongoing conversation up to a newer model. In each design, one model receives `thinking` blocks (earlier reasoning kept in the history) that a different model wrote. Such a harness faces more than the prefix check, which looks for edits to earlier conversation. The Claude API also asks whether the current model reads those blocks, with both checks sharing the same response. That additional test is called the model check.